**We ran evals when we first built our team's Cowork plugin. For a small tweak, can we skip them and just publish?**

Run them again. For a shared Claude Cowork plugin, the habit is evals before every publish, not only before the first one. Treat the eval loop, meaning your check of the skills against the cases you care about, as the gate a change has to pass.

The rule is simple to apply: if those cases don't hold up after a change, don't push that change to everyone. Running the evals after edits is the job of the plugin's named owner, the one person who also reviews changes and decides when to update or retire it.